An Enterprise Admin Console sign-in limits which cloud providers support Code Mode in Claude Code. Code Mode is the experimental feature in which Claude writes JavaScript that makes several tool calls in one step. A user who reaches a cloud provider with this sign-in needs Google Cloud's Agent Platform, or Amazon Bedrock without the Mantle endpoint. As with any cloud provider, Claude Code v2.1.331 or later is also required.